# Four mistaken beliefs about streamed `tool_use` blocks on the Claude API

When Claude calls a tool in a streamed Messages API response, the call is a `tool_use` content block, and its arguments are the block's `input` field. These four assumptions about that block lead to bugs.

**"Every fragment is a small JSON object."** The `input_json_delta` fragments are partial JSON strings, which supports maximum granularity. A `partial_json` value can be `"{\"location\": \"San Fra"`, cut off in the middle of a word. Only the final `tool_use.input` is always an object. A client can concatenate the fragments and parse the result when `content_block_stop` arrives.

**"A quiet stream is a broken stream."** By default, the API buffers each key and value in `input` until it is complete, so there might be a delay between events while the model generates a value. The finished key and value are then emitted as multiple `content_block_delta` events of chunked partial JSON.

**"Arguments always trickle in."** For a strict tool call, the input might arrive all at once at the end of the call. An interface that previews arguments has to cope with showing nothing until then.

**"Every `tool_use` block gets a stop event."** A `tool_use` block can stay open, with no `content_block_stop` event, and no block follows an open one. Seeing a `tool_use` block begin is therefore no signal to act. Run tool calls only when the stop reason, which is reported in a `message_delta` event near the end of the stream, is `tool_use`.